After an acquisition, Ingrid administers Claude for a company with two GitHub organizations. The acquired one should stop using Claude's pull request sign-off check, and she would rather not delete policy files repository by repository.

Claude Approvals, the check that reports who still has to approve a pull request, has a setting at that level. With an Owner role or the Claude Ship Admin permission, Ingrid opens **Organization settings > Claude Ship** (claude.ai/admin-settings/claude-ship), clicks **Edit** on the GitHub organization's row, and turns off **Claude Approvals**. The same steps work for a single repository whose **Edit** dialog shows **Claude Approvals**.

Beforehand, stale-approval dismissal should be on where GitHub requires approvals, and the check should be removed from branch protection rules and rulesets. Claude's approving reviews on open pull requests get dismissed last.